**Clearing old tool uses or thinking from a Claude conversation in Java**

*My Java agent loop piles up tool calls and I'd love for the API to clear some of that out. Does Claude have something for this, and what's it called in the SDK?*

The feature is context editing. It is beta in the Claude API Java SDK, so call `client.beta().messages()` and import from `com.anthropic.models.beta.messages`.

You configure it on the request builder with `.contextManagement(BetaContextManagementConfig.builder()...)`. The configuration takes an edit strategy, and there are two classes to choose from: `BetaClearToolUses20250919Edit` for clearing tool uses, which fits your case, and `BetaClearThinking20251015Edit` for clearing thinking.

Use the beta package's `MessageCreateParams`, since the non-beta package has a class with the same name.